`mcp_servers` is resent on every request of a message thread that uses MCP servers. Although a message thread (beta) lets the Claude Messages API remember the conversation's messages, the API stores neither MCP server URLs nor their tokens. The field is also fixed, with one exception: each server's authorization token may change from one request to the next. Any other difference in `mcp_servers` returns a 400 `thread_fingerprint_mismatch`, and changing the rest of the field calls for a new thread.